Starting the Model Context Protocol (MCP) server for Unreal Editor takes one console command:

```
ModelContextProtocol.StartServer
```

That command comes second in the setup order. The first step is to confirm that the ModelContextProtocol plugin and the AllToolsets plugin are both enabled in Unreal Editor. These two steps are the setup instructions given in the claude.com marketplace for the Unreal Engine Skills plugin, which lets Claude Code control the editor.